Temperature is the parameter that controls the randomness of Claude's output generation. That definition is the reference answer to one question in the evaluation set of the Claude Cookbook guide "Retrieval augmented generation", published July 2, 2024. In the recorded run, the judge model, Claude 3.5 Sonnet, accepted a more elaborate answer because it kept randomness control as the key concept.